To find out which endpoints the Zoom Auto Dialer API offers while working with the Zoom plugin for Claude, look at the plugin's endpoint inventory for that product. That inventory follows Zoom's official API Hub OpenAPI document for Auto Dialer. The Zoom plugin is partner-built and lives in the anthropics/knowledge-work-plugins repository on GitHub, and the inventory sits inside its rest-api skill as the file `references/auto-dialer.md`.